**My cleanup script got a 503 with `x-should-retry: true` while removing a plugin setting. I retried and now it's a 404. Did something break?**

Nothing broke. For the Remove Plugin Installation Setting endpoint in the Claude Plugins API (`DELETE /v1/organizations/plugins/{plugin_id}/installation_settings/{target}`, for Claude Enterprise organizations without HIPAA readiness enabled), a `503` with `x-should-retry: true` can appear when several installation-setting writes for the same Plugin arrive together. The right response is to wait a second or two and send the removal again, which you did. A `404` on that repeated request tells you the setting is already gone, so your script can treat it as done. To avoid triggering the `503` yourself, send the Plugin's installation-setting writes one at a time instead of concurrently.